**Switching from Docker Compose to Helm: what carries over**

Someone who first deployed a Claude Enterprise MCP tunnel with Docker Compose on a Linux host, and now deploys one with Helm on Kubernetes, meets a different setup procedure. One task stays identical across the two, and in both cases it belongs ahead of deployment. That task is verifying the release.